Claude Opus 5.6 requires data retention, and that requirement applies when it is named as the advisor in the Claude API advisor tool (beta), where an executor model consults an advisor model for planning. If the organization doesn't meet the requirement, the request returns `400 invalid_request_error`. The same holds for any advisor model that requires data retention. Such an organization should use `claude-opus-5-5` as the advisor:

```json
{"type": "advisor_20260301", "name": "advisor", "model": "claude-opus-5-5"}
```